Creating or updating records in bulk with CSV is the job of five tools on the Claude marketplace listing for Voluum, a performance-marketing tracking and analytics platform. For bulk creation of landers and offers, the Voluum plugin names `bulk_create_landers_csv` and `bulk_create_offers_csv`. For bulk updates to campaigns, landers and offers, it names `bulk_update_campaigns_csv`, `bulk_update_landers_csv` and `bulk_update_offers_csv`.